The monitoring dashboard for an internet provider's support chat, built on the Claude API, has a single column labeled "speed." Engineers argue about what it should contain, because one wants to compare models and another cares about when customers first see a reply.

They are describing two common latency measurements:

- **Baseline latency** is the time the model takes to process the prompt and generate the response, without considering input and output tokens per second. It gives a general idea of the model's speed.
- **Time to first token (TTFT)** runs from the moment the prompt is sent until the model generates the first token of its response.

TTFT is particularly relevant when an application uses streaming, in which the response is sent before it is complete, and aims to feel responsive to users. The team splits the column in two and watches TTFT for the streamed chat window.